A warehouse-robotics vendor expects the cost of reviewing its support agents' sessions to be about the same every day, starting on day one. The engineer building the forecast has copied a single number down the whole column.

Risk detection in self-hosted Claude Managed Agents covers sessions in two stages, so the forecast needs two kinds of row. The first check looks back and reviews sessions from the last 28 days. After that, a daily check reviews the sessions that are new or changed since the last check. The first row therefore reflects up to four weeks of history, and each later row reflects only what was added or altered since the previous check. Each review is a Claude Haiku 5.5 call billed by the server's inference provider, and checks stop at a daily limit of $2,000 USD at list prices.